Step 6 of the `claude-for-msft-365-install` setup wizard verifies, before deployment, that a model actually answers for the Claude Office add-in. At least one of Claude Sonnet 4.5 or Claude Opus 4.5 (or newer) must respond. Outlook has a higher floor: Claude Opus 4.7 or Claude Sonnet 5 (or newer). The check exists because a manifest that points at an unenabled model deploys fine and then fails silently at the first user message.